**What ties a tool result to its call?**

*I'm rebuilding a saved conversation in Python and have to write Claude's tool-calling turn myself. Does the result match up by tool name? Which class do I use for the call?*

The link is the id. In the Anthropic Python SDK, the assistant turn of a Messages API conversation holds a `ToolUseBlockParam`, imported from `anthropic.types`, which records the call's `id`, the tool `name` and the `input`:

```python
from anthropic.types import ToolUseBlockParam

assistant_turn = {
    "role": "assistant",
    "content": [
        ToolUseBlockParam(
            type="tool_use",
            id="toolu_01A09q90qw90lq917835lq9",
            name="search_knowledge_base",
            input={"query": "Acme Dashboard pricing plans"},
        ),
    ],
}
```

The next message is a user turn with a `tool_result` block, and its `tool_use_id` repeats that value exactly: `tool_use_id="toolu_01A09q90qw90lq917835lq9"`. The `search_result` blocks your knowledge base found go in that tool result's `content`.